Rafael works on a library's question-answering service in Python. His code searches the catalogue, glues the hits into one long string and passes it to Claude. A second tool of his retrieves whole documents, which he also flattens into plain text before returning them.

The Anthropic Python SDK has support for both kinds of content. Version 0.57.0, released on 2025-07-03, added support for Search Result Content Blocks, which fit his catalogue hits. Version 0.66.0, released on 2025-09-03, added support for Documents in tool results, which fits the tool that returns whole documents; a tool result is what his code sends back after Claude calls a tool. Rafael needs at least 0.57.0 for the first and at least 0.66.0 for both.